**`resume` after a `CLIJSONDecodeError` (Python Agent SDK)**

The `resume` option picks up work that a `CLIJSONDecodeError` interrupted in the Python Claude Agent SDK. That error means one message from Claude Code was longer than `max_buffer_size`. Call `disconnect()` on any open `ClaudeSDKClient` first. Then start a new `query()` or `ClaudeSDKClient` with a larger limit, and set `resume` to the stopped session's ID, which is `data["session_id"]` on the init `SystemMessage`. A larger limit looks like this:

```python
options = ClaudeAgentOptions(max_buffer_size=64 * 1024 * 1024)
```